**Whose traffic do websites see?**

*If I steer a Cowork session from my phone and Claude opens a website, does the site see my phone, or some Anthropic server?*

It sees neither. On Team and Enterprise plans where Chat and Cowork are separate options, Cowork's browser traffic comes from the user's machine, the one where the Claude desktop app runs. To the site's operators it looks like traffic from that device.

This holds even when you steer the session from web or mobile. If the desktop app runs on your office computer and you direct the task from your phone, the website sees visits from the office computer.